Canada's two AWS regions differ for Messages API calls to Claude in Amazon Bedrock. Calgary (`ca-west-1`) is limited to the Global endpoint type, which routes dynamically across all available regions, and São Paulo (`sa-east-1`) has the same limit. Canada Central (`ca-central-1`) instead matches Oregon (`us-west-2`), N. California (`us-west-1`), Ohio (`us-east-2`), and N. Virginia (`us-east-1`) in offering Global plus the multi-region inference profile named US.